**Link count and depth in a backdrop `Svg`**

The link count of a backdrop `Svg` in a Claude Code mod is the total of `<use>`, `<pattern>`, `<mask>`, `<clipPath>`, and `<marker>` elements in its `source`, capped at the number of `id` attributes. The Desktop app multiplies that count by the deepest level of nested tags, counting the root `<svg>` as a level. The product may be at most 4,096, and past that the `Svg` isn't drawn.